A Slack channel or workspace that is on a restricted runner pool needs that pool named in its Terraform configuration for Claude Tag (beta, Claude Enterprise organizations only). To find the value, read the channel or workspace through its data source, `anthropic_beta_claude_tag_slack_channel` or `anthropic_beta_claude_tag_slack_workspace`, and look at `settings.environment_id`. It holds the pool's `ccpool_` ID. Put that ID in the resource's `environment_id` setting.